Quality control of single-cell RNA sequencing (scRNA-seq) data, done with MAD-based filtering, is handled in Anthropic's bio-research plugin by the Single-Cell RNA QC skill. A researcher who instead wants deep learning on single-cell omics data, for instance with scVI, scANVI, totalVI or PeakVI, would turn to a different skill in the same plugin, named scvi-tools.